**Q: What's actually inside a Claude Code plugin? And where do I get one?**

A Claude Code plugin is a bundle of extensions. Plugins bundle LSPs (language servers, available for every major language), MCPs (connections to existing tools such as Slack), skills, agents, and custom hooks (logic that runs at points in the agent lifecycle).

To get started, run:

```
/plugin
```

You can install from the official Anthropic plugin marketplace, or from an internal marketplace if your organization has set one up. Community plugins, such as the "ralph-wiggum" plugin, are not reviewed or sanctioned by Anthropic, so check with your administrator before installing third-party plugins in a managed environment.